A nightly job at a logistics company summarizes shipment notes using Claude. Every call it makes has to carry the same workspace identifier as an HTTP header, and the C# developer would like to state that once instead of at each call site.

The Claude C# SDK offers `ClientOptions.ExtraHeaders`, a dictionary of header names and values that a client sends on every request. The options object is passed to the `AnthropicClient` constructor, and the program includes `using Anthropic.Core;`.

```csharp
using System.Collections.Generic;
using Anthropic;
using Anthropic.Core;

AnthropicClient client = new(new ClientOptions
{
    ExtraHeaders = new Dictionary<string, string> { ["anthropic-workspace-id"] = "wrkspc_..." },
});
```

The value `wrkspc_...` stands in for the real workspace id. From then on, each `client.Messages.Create` call in the job includes the `anthropic-workspace-id` header with no further code.